**Q: Let me check my understanding of the Zoom Video SDK on Windows: in a Win32 app the SDK draws the video for me, but in a C# app I draw it myself. Right?**

That's right, as the Zoom plugin's UI Integration Guide for Zoom Video SDK Windows (anthropics/knowledge-work-plugins) lays it out. The rendering path depends on the UI framework:

- **Win32** apps use the Canvas API, where the SDK renders the video directly to a window handle (HWND) that you supply.
- **WinForms** apps use the Raw Data Pipe, where your app renders the video itself.
- **WPF** apps use the Raw Data Pipe as well, plus a conversion to BitmapSource.

So both C# options put rendering in your hands, and WPF adds one more conversion step that WinForms doesn't have.